**`BetaOrganizationWebhookEndpointState`**

`BetaOrganizationWebhookEndpointState` is a type in the Claude API's beta organization Webhooks API, the API that manages an organization's webhook endpoints under `/v1/organizations/webhooks`. It indicates whether deliveries are sent to an organization webhook endpoint. The type allows exactly two values, the strings `"disabled"` and `"enabled"`, and is defined as follows:

```
BetaOrganizationWebhookEndpointState = "disabled" or "enabled"
```